**Tool runners as a production option for Managed Agents clients**

Tool runners, offered in the Python, TypeScript, and Go SDKs for Claude Managed Agents (beta), reconnect for you. That covers a weakness of a minimal stream loop whose tool handling matches only `agent.custom_tool_use` events: such a loop has no handling for dropped streams or restarts. It has a second gap too, since it never answers confirmation requests for built-in or MCP tools. If you prefer to keep your own loop, the alternative is to write the reconnection logic yourself.